Daniel's data pipeline needs a large toolchain and two hefty Docker images. He dreads waiting for those downloads every time he opens a Claude Code cloud session, and he has been hunting through settings for a switch that saves the result.

No such switch exists, because environment caching is automatic. Daniel puts the installs and image pulls in his environment's setup script, a Bash script that runs before Claude Code launches. It runs the first time a session starts in that environment. Anthropic then snapshots the filesystem, and later sessions skip the script and start with dependencies, tools and Docker images already on disk. He has nothing to enable and no snapshots to manage.

The condition is time: if setup takes longer than roughly five minutes, the environment isn't cached. A script containing `with-network-secrets` can also run again in each new session.